**Scoping prompt for a Claude skill**

A scoping prompt asks Claude to help shape a skill (written instructions that Claude opens when a job matches) before the skill is written. Claude Academy's AI Fluency for Scientists (beta) course gives this wording:

```
I want to make a skill. Here is what I want it to do: [the skill you want]

Help me scope it, so that it is useful, a good use of what you can do, and verifiable. Don't make the skill yet.
```

Claude's answer is advice. You know your work better than it does, so push back where you disagree.